Lena volunteered to write the founding document for her sponsored Model Context Protocol (MCP) working group. She has an empty file open and is guessing at headings from memory of other groups' pages.

Guessing is unnecessary, because MCP provides a charter template that every working group and interest group must follow. It is stored at `.github/CHARTER_TEMPLATE.mdx` in the `modelcontextprotocol/modelcontextprotocol` repository. Lena copies it into her charter file, which for a working group is `docs/community/working-groups/<name>.mdx`, and replaces the placeholders with her group's details.

From the repository root, with her group's name substituted for `<name>`:

```
cp .github/CHARTER_TEMPLATE.mdx docs/community/working-groups/<name>.mdx
```

The template contains `{/* */}` guidance comments, which she either deletes or leaves exactly as written. As hers is a working group, she also fills in every section marked **(WG only)**.